**Auto mode in Code sessions and Microsoft 365 write tools**

Auto mode is the mode that new Code sessions in Claude Desktop on third-party (3P) deployments start in by default. In Claude Desktop 20.12914.0 or later, its safety classifier decides whether calls to most write tools of the built-in Microsoft 365 server go ahead in a Code session, and the user gets no prompt. Before 20.12914.0, Claude asks the user before calls to Microsoft 365 write tools in a Code session. Tools set to `"ask"` in `toolPolicy` keep prompting.